`<key_implementation_notes>` is the element of `prompts/BUILD_PLAN_TEMPLATE.md` where a project's author captures important technical decisions and constraints for the coding agent in the archived anthropics/riv2025-long-horizon-coding-agent-demo repository. The template lists five topics to cover: critical implementation paths the agent should follow, the recommended implementation order (which layers to build first), monorepo structure and build dependencies, performance considerations, and the testing strategy, meaning unit, integration and e2e (end-to-end) tests and which tools to use for them.